A brewery's inventory manager clicks approve on two of the agent's pending actions, but the keg transfer never happens and the conversation stays stuck. The transfer is a custom tool in Claude Managed Agents (beta), meaning a function that the brewery's application executes. Confirming a call with `"result": "allow"` in a `user.tool_confirmation` event lets the tool run, but for a custom tool the application has to run it and send back its result. The missing piece was that second step.

The session continues once every blocking call is resolved, so one unanswered call can still hold it up. The manager's decisions need not go out one by one either: a single `events` request can carry several confirmations, each naming its own call through `tool_use_id`.